**Q: Is `clientInfo` mandatory on every request in stateless MCP?**

It is optional but recommended. After SEP-2575 ("Make MCP Stateless") reached Final status, PR #3002 changed the Model Context Protocol specification so that `io.modelcontextprotocol/clientInfo`, the request `_meta` entry that carries the client's identity, became optional. The normative wording is SHOULD: clients should include it on every request unless they are specifically configured not to do so. In practice, a client sends it by default and omits it when its configuration says to. The body of SEP-2575 is preserved as the design originally accepted, so for the exact current rule, rely on the specification at modelcontextprotocol.io/specification.